**How to start a new extension with the VillageSQL Skills plugin**

These steps use VillageSQL Skills, a Claude marketplace plugin for VillageSQL (MySQL with extensions).

**1. Install the plugin.** Its skills include one for setting up a server and one for building extensions.

**2. Set up a server if you want one locally.** The `vsql-install-server` skill gets a working VillageSQL server onto your machine and proves that it works. It chooses among three install paths (installer, Docker or source), starts the server and connects to it, then loads a bundled extension and calls one of that extension's functions.

**3. Invoke the builder with a description.** For example:

```
/vsql-extension-builder Build a JSON path query extension for MySQL
```

This prompt starts the full 7-phase workflow from scratch. The workflow opens automatically at Phase 0, in which you describe your extension and confirm your environment.

**4. Know which language you are getting.** C++ is the default, and Rust extensions are supported as well. The plugin's listing adds that the skill is commonly used to port PostgreSQL extensions to MySQL, for which it has a dedicated porting guide.

**5. Let the skill find the API.** It discovers the current VillageSQL Extension Framework (VEF) API by reading live SDK headers instead of relying on hardcoded references. The listing presents this as the way the skill remains compatible when the SDK is updated.

**6. Recover from an interruption.** If the session is interrupted, say:

```
resume
```

You can say this at any point, and the workflow continues from the last gate, or quality checkpoint, that was completed.